**Worked example: two Claude Enterprise organizations add a key on different dates**

Two organizations on Claude Enterprise each set up a customer-managed encryption key (CMEK), an encryption key that the organization supplies for the data CMEK covers. Organization A adds its key on November 3, 2026. Organization B adds its key on January 12, 2027. For each one, we work out how content is indexed for search and what might not show up.

**Step 1: find when the key takes effect.** A key takes effect up to a day after it's added. Organization A can't assume its key is active the moment setup finishes on November 3, because activation may come as late as November 4. Organization B's key may take until January 13.

**Step 2: apply the indexing rule.** Once the key is in effect, any chat or project file that's added or updated is indexed under the organization's key.

**Step 3: check the setup day.** Content added on the day the key is added might be missing from search until it's next updated. This affects November 3 content in Organization A and January 12 content in Organization B.

**Step 4: check the December 10, 2026 cutoff.** For a key added before that date, content added between key setup and December 10, 2026 might also be missing from search until its next update. Organization A falls under this rule, and Organization B doesn't.

| Item | Search outcome |
| --- | --- |
| A: project file added November 20, 2026, never updated | Might be missing |
| A: chat started December 15, 2026 | Indexed under A's key |
| B: project file added January 12, 2027, never updated | Might be missing |
| B: chat started January 20, 2027 | Indexed under B's key |